A dedicated Google Cloud project is how to restrict one team's spend on Claude Models on Google Cloud (Anthropic managed). Give the team its own project, then set a spend limit in the Claude Console for the Anthropic organization that belongs to that project. Limiting only a workspace falls short, since IAM roles granted on a project allow the team to use all of the workspaces in it.